Counting every `succeeded` result as an answered prompt overstates what a Claude batch delivered. Batches run many Messages API requests asynchronously, and a safety classifier may decline some of them. Those declined requests are reported under the same result type as the ones that Claude answered, so a pipeline that filters on type alone lets them through unnoticed. What marks them is the message's stop reason, whose value is `refusal`.